# Idira Secure AI Agents and the Identity Broker

Idira Secure AI Agents is a plugin by Palo Alto Networks. In the plugins part of the Claude marketplace it appears under the shorter title "Secure AI Agents," with the one-line description "Secure AI agent access with identity-first controls."

The design centers on a component called the Idira Identity Broker. According to the marketplace listing, the plugin connects Claude to any MCP (Model Context Protocol) server and database through one governed path, and the broker is that path.

Before Claude can use a resource this way, the organization's security team registers it in Idira. Registration happens once for each MCP server or database. The team can pick the resource from Idira's curated catalog or bring it from the organization's own environment, and Claude then reaches it through the broker.

The listing describes three things that happen to every request:

1. **Attribution.** The request is tied to two parties, the signed-in user and the agent.
2. **Policy check.** The request is checked against a deny-by-default policy, meaning a policy that refuses access unless it has been allowed. The check goes down to the individual tool, a finer level than the server or database as a whole.
3. **Recording.** The request is written to the audit log.

Registration and these per-request steps run on different schedules. The security team registers a resource a single time, whereas Palo Alto Networks' listing says attribution, the policy check and logging apply to each request.